With an email tool disabled for safety, an eval of a Claude agent has no sent message to inspect. The grader turns to what remains observable, namely the tool calls the model made and the text it wrote. This shift applies to any tool that cannot be executed safely or reproducibly. The stand-in is called a stub, and it may, if useful, play back canned tool results.